Ownership, debt capital structure, and mergers and acquisitions each show up in the name of a FactSet tool for Claude: `FactSet_Ownership`, `FactSet_DebtCapitalStructure` and `FactSet_MergersAcquisitions`. Two further names include the word "Private", namely `FactSet_PrivateCompany` and `FactSet_PrivateEquityVC`, and another tool is `FactSet_CorporateActivismGovernance`. The Claude marketplace lists all six under FactSet AI-Ready Data.